**Spreadsheet attachment has a `claude_proj_file_` ID**

*I thought uploads in the Compliance API always began with `claude_file_`. This spreadsheet's ID starts with `claude_proj_file_`. Is it a different kind of object?*

It is still a `project_file`, the attachment type for file uploads such as PDFs, images, and spreadsheets. Two ID prefixes exist for that type. `claude_file_` is the usual one, and `claude_proj_file_` appears for projects in the new projects experience, where a project is one ongoing conversation that Claude coordinates.

Whichever prefix you see, fetch the content with the Download file content endpoint. The prefix looks similar to `claude_proj_doc_`, but that one belongs to the other attachment type, `project_doc`, which uses a different endpoint. Check the entry's `type` field to pick the call. All of this is limited to Claude Enterprise organizations.